**Worked example: running the equity-research sector command with and without an argument**

Two analysts use the equity-research vertical plugin from anthropics/financial-services, an Anthropic repository on GitHub in which a vertical plugin is a bundle of skills, slash commands and data connectors for one area of financial services. Both want an overview of an industry, so both turn to the plugin's sector slash command. Its file, `commands/sector.md`, describes it as "Create a sector overview report" and gives "[sector or industry]" as the argument hint.

*Case 1: a sector is given.* The first analyst runs the command with "semiconductors" as the argument. The rule that applies is "If a sector is provided, use it." Claude's instruction is therefore to take semiconductors as the subject of the report.

*Case 2: the argument is left out.* The second analyst runs the command with nothing after it. Here the other half of the rule applies: "Otherwise ask the user which industry to cover." Claude is told to put that question to the analyst. Suppose the answer is regional banks; that becomes the subject.

*What the cases share.* Only the way the industry gets chosen differs. In both, the command has Claude load the `sector-overview` skill and write an industry landscape report, and in both the report is to cover the same three topics:

1. Market sizing
2. Competitive dynamics
3. Investment implications

*After the report is drafted.* According to the repository's README, nothing in the repository is investment, legal, tax or accounting advice, and every output of its agents is staged for human sign-off. The README also makes users responsible for verifying outputs, so each analyst has to check the draft on semiconductors or regional banks.